**Worked Example: Routing a Team's Questions Through the Anthropic Privacy Center**

An administrator at a company on Claude's Team plan collects questions from colleagues and matches each to an article. Because the Team plan falls under the Commercial Customers collection at privacy.claude.com, along with the Enterprise plan, the API and the Console, she works from that collection.

A salesperson who dictates messages in the Claude Mobile Apps asks what gets collected. She sends him "What Personal data is collected when using dictation on the Claude Mobile Apps?" Another colleague wonders whether Claude knows where staff are, which matches "Does Claude use my team members' location?" A developer curious about Computer use receives "What personal data will be processed by Computer use?"

The operations lead asks where Anthropic's servers are and whether models run in the EU. One article covers both points: "Where are your servers located? Do you host your models on EU servers?" His follow-up about government access leads to "What is Anthropic's policy for handling governmental requests for user information?"

The person who runs the company website asks about Anthropic's web crawler. She points to "Does Anthropic crawl data from the web, and how can site owners block the crawler?" A designer asks where suspected copyright infringement by a user would be reported, and the matching article is "I think a user is infringing my copyright. How do I report it?"

Her own remaining question is where to find Anthropic's Data Processing Addendum (DPA), which commercial customers can view and sign. "How do I view and sign your Data Processing Addendum (DPA)?" gives the instructions.